**Entries to update beyond the main Salesforce configuration**

Editing the main marketplace entry and the main MCP server entry does not finish the configuration step of migrating Claude Desktop from the Salesforce beta if duplicates of those entries exist elsewhere. Each duplicate needs the new values before Salesforce retires the `headless-360` server on March 8, 2027: the `salesforce/salesforce-skills` repo at `claude-prod-ga`, the current server URL and the newly issued Consumer Key. The place to look for such copies is each group's permission policy.